**How to set up a Python project for the Claude Cookbook's Programmatic Tool Calling tutorial**

Programmatic Tool Calling (PTC) lets Claude call tools from code that it writes. These steps prepare the environment used by the Claude Cookbook PTC tutorial of November 24, 2025, which analyzes a mock expense API.

1. Confirm the prerequisites. You need Python 3.11 or higher, an Anthropic API key, and version 0.72 or later of the Anthropic Python SDK.

2. Store the key in a `.env` file:

```
ANTHROPIC_API_KEY=your_key_here
```

3. Load the variables, choose the model and create the client. The tutorial's code runs on `claude-sonnet-4-6`.

```python
from dotenv import load_dotenv
import anthropic

load_dotenv()
MODEL = "claude-sonnet-4-6"
client = anthropic.Anthropic()
```

4. Describe every tool for the Messages API. Each definition has four fields: `name`, `description`, `input_schema` and `input_examples`. The schema is an object schema with `"type": "object"`, `properties` and a `required` list. The description below is shortened.

```python
{
    "name": "get_team_members",
    "description": "Returns a list of team members for a given department.",
    "input_schema": {
        "type": "object",
        "properties": {
            "department": {
                "type": "string",
                "description": "The department name. Case-insensitive.",
            }
        },
        "required": ["department"],
    },
    "input_examples": [{"department": "engineering"}],
}
```

5. Connect tool names to the Python functions behind them. With this dictionary, the application can look up and run whichever tool Claude requests.

```python
from utils.team_expense_api import get_custom_budget, get_expenses, get_team_members

tool_functions = {
    "get_team_members": get_team_members,
    "get_expenses": get_expenses,
    "get_custom_budget": get_custom_budget,
}
```